**`"cyber": null` under `programs`. Will that block attribution?**

It won't. Attribution, which ties a Claude API request to an end customer's user profile, doesn't use `programs` at all.

That field gives the end customer's status in each Anthropic program that the API reports, and the Cyber Verification Program is one of them. The documented example response for a new user profile shows this:

```json
"programs": {
  "cyber": null
}
```

Anthropic fills in `programs`, so there is nothing for you to supply, and you should leave it out of `POST /v1/user_profiles`. Requests are attributed by the profile's `uprof_` ID, which you send in the `anthropic-user-profile-id` header.